**Is there a simple rule for where a Managed Agents tool's span comes from?**

*I had assumed all tool spans came from one place, but now I'm unsure which kind of OpenTelemetry tracing to turn on.*

Ask what executes the tool, since that decides the kind of tracing:

| What runs the tool | What traces it |
| --- | --- |
| The API | API tracing |
| The SDK's session tool runner | SDK tracing (Python, TypeScript, Go) |
| A self-hosted sandbox's environment worker | SDK tracing (Python, TypeScript, Go) |

SDK tracing means spans that the Anthropic SDK emits in your own process. API tracing covers the session and the agent's work in it. Managed Agents SDK tracing is listed for the Claude API, Claude Platform on AWS, and Claude Models on Google Cloud (Anthropic managed), with all models.